"Discounts cannot be applied retroactively to usage," Anthropic states in its October 22, 2026 announcement for Google Cloud customers. For anyone holding an existing discount, the advice is therefore to speak with an account executive first, either the Anthropic one or the Google Cloud one, so the discount is applied correctly. That contact should happen before any use of Claude Models on Google Cloud (Anthropic managed).